**How do I turn on web search mid-run in the Anthropic Go SDK tool runner? There's no handler for me to write.**

Use `AddToolParams`. It sends a tool definition to the model exactly as given and is meant for server tools such as web search:

```go
runner.AddToolParams(anthropic.BetaToolUnionParam{
	OfWebSearchTool20250305: &anthropic.BetaWebSearchTool20250305Param{MaxUses: anthropic.Int(3)},
})
```

Keep client tools out of this method, because the runner never runs a client tool added through it. A call to such a tool gets the same "not found" error result as a call to an unknown tool, and a tool the runner was running under that name stops running straight away. For tools with your own handler, call `AddTools`. Both methods need the `inline-tools-2026-09-15` beta, which you pass in `Betas` yourself.